Before a big presentation, Gabriel usually corners a colleague and asks to be grilled on his findings. This week nobody is free. He works in staff training, has charted an employee survey CSV in the Claude app, and worries that he will claim one thing causes another when the data doesn't support it.

Claude can turn the correlation matrix it built, the grid of how each pair of variables relates, into a quiz. Gabriel types:

```
Quiz me on the matrix. Show me a few cells and ask what I'd conclude — catch me if I read causation into a confound.
```

Claude picks cells from the matrix, and Gabriel says what he would conclude from each. Claude catches overclaims, such as treating a confound (a third factor behind both variables) as cause and effect, before his audience does.